**Q: I've built against plenty of REST APIs, so I expected to create a Zoom Scheduler event with a POST to `/scheduler/events`. That endpoint exists, doesn't it?**

It isn't in the Scheduler inventory of the partner-built Zoom plugin for Claude, which lists no POST operation for scheduled events. The scheduled events tag of the Zoom Scheduler API has five operations there, shown with their operation IDs:

```
GET    /scheduler/events                                   list_scheduled_events
GET    /scheduler/events/{eventId}                         get_scheduled_events
PATCH  /scheduler/events/{eventId}                         patch_scheduled_events
DELETE /scheduler/events/{eventId}                         delete_scheduled_events
GET    /scheduler/events/{eventId}/attendees/{attendeeId}  get_scheduled_event_attendee
```

With these you can list events, get, patch or delete one event by its `eventId`, and get one attendee of an event by supplying both `eventId` and `attendeeId`.